**Q: When Claude uses Anthropic's pdf skill to fill out a form, where does it start? Does it just write a script right away?**

No. The FORMS.md file of the pdf skill, in the anthropics/skills GitHub repository, opens with a firm rule for Claude: "You MUST complete these steps in order. Do not skip ahead to writing code." The first step is finding out whether the PDF has fillable form fields. Claude does that by running this script from the directory that holds FORMS.md:

```
python scripts/check_fillable_fields.py <file.pdf>
```

The result decides the route. Claude then follows either the instructions headed "Fillable fields" or the ones headed "Non-fillable fields".